The Agent SDK is the interface for embedding Claude in a TypeScript or Python app. Through it, the app receives each message programmatically. It is one of the ways to get structured conversation data from Claude Code, alongside `claude -p` with JSON output, `claude -p --resume`, and the `transcript_path` field of hooks. Among these, the Agent SDK is the choice when your own application hosts Claude.